Six months into a job at a veterinary supplies distributor, Kenji is surprised to hear a coworker say that the company can see data from their Claude accounts. He does not remember being told and wonders when that information is normally given.

Kenji's account is part of Claude for Work, Anthropic's name for an organization's Team or Enterprise plan. Details about data access and control are shared with a member at the time the Claude for Work plan account is set up.

On these plans, the organization's designated Primary Owner manages the Work account and its data, can request data exports that may contain conversations, uploaded files and usage patterns, and can remove access if necessary. If Kenji has further privacy questions, he is encouraged to contact his organization's account owner or owners.